An office administrator at a property management firm, Kenji, has been handed the company card and asked to "pay for Claude so the developer can get going." He expects a checkout form with only a card number and wants to know what to gather beforehand.

What Kenji is buying is usage credits for the firm's Claude Console organization, the prepaid balance needed for the Claude API and Workbench. The process asks for more than payment. First, he fills out some additional information about the organization and about its use case. After that, he enters the payment details and funds the account. Since the use case comes before the payment step, Kenji can save himself a delay by asking the developer ahead of time what the firm plans to build with the Claude API.